**Glossary of identifiers in the Claude Tag API**

The Claude Tag API (beta, Claude Enterprise organizations only) manages Claude Tag in Slack. Its identifiers can be told apart by how they begin.

**`apc_`**: a Bundle credential. It is the credential's `id` and fills `{credential_id}` in paths.

**`apr_`**: a domain entry, seen as its `id` and as `{domain_id}` in paths.

**`btgt_`**: a Bundle target, seen as its `id` and as `{target_id}` in paths.

**`C`, `G`**: Slack's own channel ID. It appears as `slack.channel_id` in bodies and responses, and it is the value of the `slack_channel_id` query parameter.

**`capp_`**: a Claude Tag Bundle, seen as its `id` and as `{bundle_id}` in paths.

**`slch_`**: the `id` that the API issues for a channel. In a request body or a response, `slack_channel_id` holds this value. In the query parameter of the same name it returns `400`, since it begins with the wrong letter.

**`slws_`**: the `id` that the API issues for a Slack workspace, carried by `slack_workspace_id` in bodies and responses. As a query parameter value it also returns `400`.

**`T`, `E`**: Slack's own workspace ID, with `E` marking an Enterprise Grid. Slack's API calls a workspace a team, so this is the team ID. It appears as `slack.workspace_id` and in the `slack_workspace_id` query parameter.

**`wrkspc_`**: a Claude Platform workspace, unrelated to any entry above.

*SDK spellings.* The names `slack_channel_id` and `slack_workspace_id` become `slackChannelId` and `slackWorkspaceId` in Java, `slackChannelID` and `slackWorkspaceID` in PHP, and `SlackChannelID` and `SlackWorkspaceID` in both C# and Go.